A developer on a smartwatch notification service wants short replies from Claude. He tries to write the request as `MessageCreateParams { ... }` with the system prompt as a field, and the compiler rejects it.

Struct literals don't compile for types in the Claude API Rust SDK (the `anthropic` crate, in beta). Optional fields are set through methods: each optional field has a setter of the same name. The system prompt is therefore added with `.system(...)` after the required arguments:

```rust
use anthropic::types::messages::{MessageCreateParams, MessageParam};

let params = MessageCreateParams::new(
    "claude-opus-5-6",
    [MessageParam::user("Summarize today's alerts.")],
    16000, // max_tokens
);
let params = params.system("Be brief.");
```

Types with several required fields offer a second route: start with `builder()`, supply the fields, and finish with `build()`.